**We have a house template with carefully set table widths and heading styles. Will content drafted by Claude for Word blow up the layout?**

Template filling in Claude for Word uses your template's formatting when it generates content. Sections are drafted in the document's own heading and paragraph styles, so new headings, bullets, and table entries match what's already there. Tables populate in place, without reflowing the layout or changing column widths.

For prose, try "Draft the Key Risks section with four risks in the template's style." For a table, try "Populate the summary table with revenue, gross margin, and net retention for the last three years." The Claude for Word add-in is generally available to Pro, Max, Team, and Enterprise plans.